`RemoteCommand` doesn't place a Claude Desktop SSH session inside a container. If the `~/.ssh/config` entry that you connect with uses `RemoteCommand` to enter one, the session runs on the machine that `ssh` logs in to. For a container that publishes no SSH port, connect with a `ProxyCommand` so that the session runs in the container itself.